Survey data on leader optimism about AI agents, barriers to adopting them, changes in how employees spend their time, and plans for more complex agents in 2026 is gathered in one chapter of a claude.com guide. Each chart there separates respondents into Startups & SMBs, Mid-Market and Enterprises, where SMBs means small and mid-sized businesses. That chapter is "The path forward," Chapter 04 of the 2026 State of AI Agents Report, and its stated theme is driving AI agent adoption in 2026.